An operations lead at a restaurant menu-costing service ends a chain's special arrangement from the admin panel and wants the chain's record to refresh without someone remembering to check it later.

When the arrangement is Enterprise Frontier Safeguards (EFS), offered to customers through Claude Platform, a webhook helps. Anthropic sends a `user_profile.program_status_updated` event to a subscribed webhook endpoint when a customer's EFS status might have changed. Ending EFS for a customer is one example trigger. Others include Anthropic approving the customer, Anthropic withdrawing approval, and one of the customer's EFS features becoming `inactive`.

The developer subscribes an endpoint to the event. Because the event means "might have changed" and holds no status, the handler retrieves the user profile with `GET /v1/user_profiles/{id}` and reads `programs.efs`. Some changes send no event, so a scheduled check is still needed.